**`"type": "url"` in a Claude image source**

`"type": "url"` marks the `source` of a Claude API image block as a link. Such a source has just two keys: `type` and `url`, the address of the picture. The `media_type` and `data` fields that a base64 source uses do not appear, and the client code has no file to read and nothing to base64-encode. As a Python dictionary for a message's `content` list in the Anthropic Python SDK, the block is:

```python
{
    "type": "image",
    "source": {
        "type": "url",
        "url": "https://example.com/image.png"
    }
}
```